Companies that receive Enterprise Frontier Safeguards (EFS) by way of a platform have that platform as their contact for Safety Cases, including when they hold their own bucket and review the cases themselves. One Anthropic resource does not address their situation. A company served through a platform falls outside what the Enterprise Frontier Safeguards FAQ covers.